**Keeping refusal recovery when porting code to a cloud platform**

Suppose a Python service passes a list of fallback models with each request so that a safety decline gets retried, and the team now moves it to Vertex AI. The server-side beta parameter it relied on, `fallbacks`, does not exist there, nor on Microsoft Foundry or Amazon Bedrock, and it is not listed for Claude Platform on AWS. The fallback has to happen client-side in these environments. The component for that is `BetaRefusalFallbackMiddleware`, registered on the Anthropic SDK client.